A 400 can come back from `GET /v1/organizations/plugins/{plugin_id}/versions/{version}` when the organization to read is given in a form that is not a UUID and not an ID starting with `org_`. A 404 comes back instead when that organization falls outside the children of the key's parent, or when it lacks access to the Plugins API, which is limited to Claude Enterprise. Both outcomes trace to the `organization_id` query parameter of Get Plugin Version.